CLAUDE.md in a shared repository grows the way any unowned config file does, Anthropic warns: every team appends its own instructions and nothing gets deleted. Because Claude Code loads every line into every session for every engineer in the repo, relevant or not, the file consumes tokens and dilutes adherence to the instructions that matter. Anthropic's advice as it grows is to push team-specific conventions into path-scoped rules and procedures into skills, where they load only when relevant.